BAAs (Business Associate Agreements) matter to Enterprise Frontier Safeguards (EFS) on Amazon Bedrock according to the counterparty. One signed with the cloud provider changes nothing about protected health information (PHI): EFS is still not to be used for traffic that includes it. One signed with Anthropic has a broader effect, since EFS is then not currently available to the company's organization on this platform. EFS is the program that keeps retained prompts and responses in customer-controlled storage.